# Questions and Answers on Revenue Accelerator Endpoints

These answers describe the Zoom Revenue Accelerator API as inventoried in the partner-built Zoom plugin of anthropics/knowledge-work-plugins. Paths follow the base URL `https://api.zoom.us/v2`, and operation IDs are given in parentheses.

**How is a CRM API connection registered, inspected and removed?**
One path, `/zra/crm/settings`, covers all three. POST registers the connection (`registerCrm`), GET fetches the current registration (`getCrmRegistration`) and DELETE unregisters it (`unregisterCrm`).

**Does a team's lifecycle also fit on one path?**
It takes two. Creation is `POST /zra/team` (`CreateTeam`). An existing team is addressed at `/zra/team/{teamId}`, where GET gives team detail (`GetTeamDetail`), PATCH changes the team name (`UpdateTeam`) and DELETE removes the team (`DeleteTeam`).

**Which call gives a team a different parent?**
That is `PATCH /zra/team/{teamId}/parent_team` (`MoveTeam`), a separate operation from the name update.

**Where are unassigned team users listed?**
They are returned by `GET /zra/team/unassigned_team_users` (`ListUnassignedTeamUsers`).

**What separates `granted-from` from `granted-to`?**
Both sit under `/zra/team/{teamId}/access/` and handle additional access. With `granted-from`, POST grants additional access to the current team (`AddSharedFromTeams`) and DELETE removes it from the current team (`DeleteSharedFromTeams`). With `granted-to`, POST grants additional access to target teams (`AddSharedToTeams`) and DELETE removes it from target teams (`DeleteSharedToTeams`).

**What does the ScheduleMeetings tag offer?**
It holds exactly one operation, `GET /zra/scheduled` (`Listallscheduledmeetings`), which lists scheduled meetings.